**Letting Claude script a music sequencer's helpers**

A hobbyist's music sequencer already defines functions for transposing, quantizing and layering tracks. The developer wants Claude to combine them in a script without moving anything to another system.

Client-side direct execution is one way to implement programmatic tool calling, the pattern in which Claude calls tools from code. The developer gives Claude a code execution tool and describes which functions exist in that environment. When Claude calls the tool with code, the application runs it locally, where the transpose and quantize functions are defined.

The benefits are minimal re-architecting and full control over the environment and the instructions. The costs are serious: the sequencer would run untrusted code outside a sandbox, and tool calls can be vectors for code injection. Anthropic-managed programmatic tool calling, by contrast, runs the code in a sandbox.